Anthropic, PBC and the recipients of software it distributes may reproduce, publicly display, publicly perform, sublicense and distribute Contributions to the Anthropic SDK for Rust, prepare derivative works of them, and do the same with those derivative works. The Contributor grants these copyright permissions at no charge and royalty-free, on a non-exclusive, worldwide, perpetual and irrevocable basis, subject to the agreement's terms. The grant is section 2 of the project's Individual Contributor License Agreement v2.2.